During a review of a spreadsheet-formula assistant, an engineer argues for removing live streaming of tool arguments. He believes that turning it on made Claude start producing malformed parameters, since the failures appeared in client logs right afterward.

The setting in question is `eager_input_streaming`, which stops the Claude API from buffering and validating a tool's input before emitting it. It does not create malformed parameters. Under the buffered default, the server would have delivered the same broken parameter as a single string value. Eager mode moves that failure to the client.

The decision is therefore about where the failure is handled. If the assistant keeps the setting, fragments arrive immediately, and the client must check that `stop_reason` is `tool_use`, validate input against the schema, and guard against parse errors. Leaving it off is the right choice when the client has no way to handle invalid JSON.